How long data lasts after a Claude API call depends on which data it is. A prompt and its response normally do not outlive the API response. The exceptions are a model with data retention requirements of its own, compliance with law, and combating misuse. A tool's schema is different when the tool sets `strict: true`: it stays cached for as long as 24 hours after it was last used. These are the two retention rules of strict tool use.